**The Bash tool and `which` flags**

Claude Code's Bash tool asks for permission before it runs the `which` command with certain flags. Claude Code 2.1.319 (November 6, 2026) made this change, and it applies to flags that fall outside a set of lookup and display flags. When Claude tries to run `which` with one of those other flags, the user sees a permission prompt first.